**What needs a backup before a session goes away?**

Of a session's files, the ones the agent generated are the ones at risk. They live in the filesystem of the Claude Managed Agents (beta) session and vanish with it for good, which makes downloading them a step to finish beforehand. Uploads made through the Files API stay available. The agent, its environment, skills, vaults and memory stores also remain, since they exist independently. The operation with this scope is session deletion, `client.beta.sessions.delete(session.id)` in the Python SDK.